Which edits does a tool definition need if you forced that tool on an earlier model and now target Claude Sonnet 5.6? Go through its schema and add `additionalProperties: false` to each object. Revise the schema keywords, because only a subset of JSON Schema is supported, and revise the code that handles responses. These edits go with strict tool use, which is turned on by marking the tool `strict: true`. Tools that don't need the flag should go without it, and it isn't accepted by the browser use, computer use or MCP toolsets.